**I'm charting the three Claude API input-token fields per turn for a long conversation. What shape should the lines have if prompt caching works?**

Expect one rising line and two low ones. In a steady multi-turn loop, each request reads everything accumulated so far and writes only what the last turn added, which gives the response's `usage` object this pattern:

- `cache_read_input_tokens` covers the whole prior prefix, so it is large and grows turn over turn.
- `cache_creation_input_tokens` stays small relative to the conversation, at roughly the previous assistant output plus the newly appended input.
- `input_tokens` covers just the tail after the last breakpoint, the `cache_control` position up to which the prompt is cached.

A chart where the creation line sits near the full conversation size on every request shows a loop that is rewriting its cache each time.